**I remember reading that Cox Communications got about seven times its money back on AI in the first year. Is that right, and who said so?**

Yes, that matches the company's claim. In Anthropic's Q&A dated June 25, 2026, Cox Communications president Mark Greatrex said: "We now know we got a 7x ROI on our first year of investment." ROI means return on investment, and the figure covers the first year of Cox's AI investment. Greatrex also said Cox had kept up the pace of AI investment even as a lot of its other discretionary development had been trimmed. He credited the results for that, saying that belief in AI had remained because of them.